With a `proj_` ID and a `uprof_` ID on a sticky note, a developer of a genealogy research tool wants the smallest Python call that sends one archive society's traffic through its own Amazon Bedrock project.

The society is onboarded to Enterprise Frontier Safeguards (EFS), which stores retained prompts and responses where the customer controls them. He installs the latest Anthropic Python SDK and its Bedrock package, then sends this to Claude Fable 5.2:

```python
from anthropic import AnthropicBedrock

client = AnthropicBedrock(aws_region="us-east-1")

message = client.messages.create(
    model="us.anthropic.claude-fable-5-2",
    max_tokens=128,
    messages=[{"role": "user", "content": "Hello"}],
    user_profile_id="uprof_011CZkZCu8hGbp5mYRQgUmz9",
    extra_headers={"X-Amzn-Bedrock-ProjectIdentifier": "proj_abc123def456"},
)

print(message.content)
```

The Region must be the project's Region, and the profile must be the one linked to the project; a missing or different profile yields a 400 error. The project ID goes in a header because this client calls `InvokeModel`.